**Q: My understanding is that Claude for Manufacturing checks whether we can build a part before it asks the customer any questions. Do I have the order right?**

Yes. In the customer-inquiry-intake skill of Anthropic's Claude for Manufacturing plugin, Step 4 checks manufacturability before anything goes to the customer. It compares the request with the plant's known constraints: materials, processes, size envelope, demonstrated tolerance capability and certifications held. The check runs on whatever has been stated so far, and the envelope and tolerances read off the drawing count as stated, with their source. The skill's example is a 0.002 in true position read from KC-2, a key characteristic labelled on the drawing, which is checked against demonstrated capability like any other stated requirement.